# Project tags in the Claude API's beta Organization endpoints

Project tagging in the Claude API's beta Organization endpoints has three parts: the organization's tag keys, the list of values kept on each key, and the tags that an individual project carries.

**Tag keys.** The organization's keys are listed, newest first, by `GET /v1/organizations/apps/project_tag_keys`. A single key is fetched with `GET /v1/organizations/apps/project_tag_keys/{project_tag_key_id}`, which retrieves the key whether or not it has been archived.

**Values on a key.** Reading a key's list of values and adding to it use the same path:

```
GET  /v1/organizations/apps/project_tag_keys/{project_tag_key_id}/values
POST /v1/organizations/apps/project_tag_keys/{project_tag_key_id}/values
```

The `GET` sorts the values by their lower-case form. The `POST` adds one value to the list. When the value is on the list already, the API returns it unchanged. Adding does not revive an archived value: it stays archived, and for that reason the caller should look at `archived_at` in the response.

**A project's tags.** The tags of one project are read and written at a path that carries the project's identifier:

```
GET  /v1/organizations/apps/projects/{claude_project_id}/tags
POST /v1/organizations/apps/projects/{claude_project_id}/tags
```

A `GET` retrieves the project's tags. A `POST` sets or removes tags, and it works as a merge into the tags that the project has rather than as a replacement of the whole set. If a project holds values for three keys and a request names only one of them, the other two values are kept.